A developer tuning prompts for a real-estate listing generator wants two things from his test runs: trace records handled by a tracing setup of his choosing, and the full prompt and reply text inside them.

The Anthropic Python SDK takes both OpenTelemetry settings in one `open_telemetry` dictionary. The `tracer_provider` key picks the object that creates spans (trace records) and passes them to an exporter. Setting `content_mode` under `traces` to `content` replaces the `metadata_only` default and records prompts and responses.

```python
from anthropic import Anthropic
from opentelemetry.sdk.trace import TracerProvider
from opentelemetry.sdk.trace.export import ConsoleSpanExporter, SimpleSpanProcessor

provider = TracerProvider()
provider.add_span_processor(SimpleSpanProcessor(ConsoleSpanExporter()))

client = Anthropic(
    open_telemetry={"tracer_provider": provider, "traces": {"content_mode": "content"}}
)
```

The dictionary overrides all `ANTHROPIC_OPEN_TELEMETRY*` environment variables, and omitted keys use their defaults.